**`$schema`, `description`, `version`, and `metadata` in a Claude Code `marketplace.json`**

`$schema`, `description`, and `version` are optional top-level strings in `marketplace.json`, the file that defines a Claude Code plugin marketplace. `$schema` holds a JSON Schema URL for editor autocomplete and is ignored at load time. `description` is shown to users, and `claude plugin validate` warns if it's absent. `version` is the marketplace manifest version. `metadata.description` and `metadata.version` are alternate places for those last two values. `metadata.pluginRoot` names the directory under which bare plugin source names resolve.

```json
"description": "Internal developer tools",
"version": "1.0.0"
```